The hookify README has a "Future Enhancements" list with five items for this Anthropic plugin, which creates hooks from markdown rule files:

- Severity levels (error/warning/info distinctions)
- Rule templates library
- Interactive pattern builder
- Hook testing utilities
- JSON format support (in addition to markdown)

These are listed as future additions rather than as current features of hookify.